A security architect at a retail chain is mapping where company information could leak once staff begin working with Claude. She lists three places: data sitting in storage, data moving between systems, and data being actively worked on. Cyera Agent Guardian, a product from Cyera offered on the Claude Marketplace, claims to cover all three. According to Cyera's listing, Agent Guardian establishes an active control layer across Claude environments and secures data "at rest, in motion, and in use," which are the three states on her list. The listing adds that it provides continuous visibility, governance, and control at every interaction point. On her diagram, she can place Agent Guardian as a layer spanning the company's Claude environments, and mark the coverage as Cyera's stated capability.